**Doing the Console's Add key step in Python**

Clicking **Add key** in the Claude Console registers a customer-managed encryption key (CMEK) with Claude Platform. Code can do the same through the Admin API by sending a friendly name, the geo value `"us"`, and a dictionary that describes the key, with `type` set to `"aws"`, `"gcp"`, or `"azure"`. The Python SDK method is `external_keys.create`, shown here for Google Cloud KMS:

```python
client = anthropic.Anthropic()

external_key = client.organization.external_keys.create(
    display_name="<friendly-name>",
    geo="us",
    provider_config={
        "type": "gcp",
        "key_name": "projects/<your-project-id>/locations/<region>/keyRings/<your-keyring-name>/cryptoKeys/<your-key-name>",
    },
)
```